More room in Claude or Claude Code isn't something these credits buy: the plan's usage limits there don't move, Claude Code isn't a covered product, and neither is extra usage in the Claude apps. An agent a developer builds with the Claude Agent SDK, by contrast, can draw on the balance. That split describes the monthly API credits bundled with Claude Max, Ultra, and Team plans.